A developer at a language-learning startup saved a bookmark from the last download of Claude organization events, expecting the next run to fetch fresh ones. Each run travels further into the past instead.

The bookmark is the wrong one of a pair. The Compliance API Activity Feed matches each cursor to a direction:

| Goal | Save | Send as |
| --- | --- | --- |
| Newer activities (incremental read) | `first_id` | `before_id` |
| Opposite direction (backfill) | `last_id` | `after_id` |

This job has been saving `last_id` and sending `after_id`, which is the backfill walk. For incremental reads, page through `/v1/compliance/activities` until `has_more` is `false`, persist `first_id` from that final response, and pass it as `before_id` on the next run. Cursors are opaque strings, so the value goes back unchanged and is never parsed.